"Claude for Teachers in action" is a tutorial on Claude Academy, found under "Start here" in the Claude for K-12 collection. It shows an elementary school teacher working with Claude for Teachers. She uses it to reflect on each day's lesson and to plan the lesson for the following day, and this happens on a schedule that she sets.